# Troubleshooting: `web_fetch` Will Not Open a URL in Managed Agents

**Applies to:** Claude Managed Agents, in beta with the header `managed-agents-2026-04-01`.

**Symptom.** An agent tries to read a page with `web_fetch` and cannot.

**Background.** `web_fetch` and `web_search` do not run in the sandbox. They run on Anthropic's servers. By contrast, `bash` and the file tools do run in the sandbox, which in a cloud environment is an isolated Linux container for each session, and they are limited by environment networking, the tool set, and permission policies. The two groups have different limits, so check the ones that apply to the web tools.

**Checks.**

1. *Has the URL appeared in the session?* `web_fetch` opens only URLs that have already appeared there. An address that has not yet come up in the session is not one it will open.
2. *Does the tool's domain list permit the site?* Each web tool is limited by its own domain list.
3. *What do the organization's settings allow?* The web search and web fetch settings in the Claude Console also limit these tools.
4. *Is the cloud environment `limited`?* If so, the environment's allowed hosts restrict `web_search` and `web_fetch` too, even though they run outside the container.

**A fix to avoid.** Opening the network to make one fetch succeed creates a different problem: an open network lets data out. A `bash` command could, for example, post a file to an outside host. Limited networking and the `web_fetch` domain list are the controls against that risk, so allow the specific site the task needs and keep both controls in place.